A developer writing a log parser for his company's Claude activity records hits an entry with an alarming word in its type name. He assumes it signals corrupted data or a penalty and nearly routes it to the incident channel.

The entry comes from Anthropic's Compliance API feed, `GET /v1/compliance/activities`, where a "taint" is a compliance marker on an organization. One example is the marker that records the organization's HIPAA configuration. `org_taint_added` logs such a marker being added to an organization, and `org_taint_removed` logs one being removed from it. His parser can label the pair as compliance marker changes. To inspect those entries alone, he filters by type:

```http
GET /v1/compliance/activities?activity_types[]=org_taint_added&activity_types[]=org_taint_removed
```

The feed covers the caller's parent organization or, for an organization with no parent, the organization itself.